Knowledge management and retrieval were the top overall use cases for AI agents cited by 56% of the financial services firms that were using or assessing agentic AI, meaning AI systems that act on work. That group of firms made up 42% of financial services firms. These numbers come from a 2026 NVIDIA survey that Anthropic cites in the foreword of its guide "Claude for the financial industry."